**I'd like to jot some metadata of my own into the hidden dotfile inside each memory folder. Any harm?**

There is: syncing stops for that directory. In a self-hosted Claude Managed Agents sandbox, every memory store directory under `/mnt/memory/` contains a marker file named `.anthropic-memory-store`. The SDK worker, `EnvironmentWorker` (Python, TypeScript or Go), won't sync a directory whose marker has been altered, and it treats a missing marker the same way.

Without that sync, the agent's changed files are not uploaded and remote changes are not written to disk. Keep the marker exactly as it is, neither edited nor deleted, and record your metadata somewhere else.